Documented acceptable use and incident response policies are the Foundation-tier AI governance capability in Anthropic's guide "Zero Trust for AI agents," where Foundation means minimum viable security for smaller deployments or initial implementations. An organization at this tier defines acceptable AI use cases and prohibited activities, establishes incident response procedures that address agent compromise, and documents who approves agent deployments. It also addresses Shadow AI, where employees use LLMs without IT approval.